**Judging each flagged message on its own**

*One of our Safety Cases lists several messages, and only some were really a problem. Can the response reflect that, or is it all or nothing?*

It can. The beta Safety Cases API accepts an optional `verdicts` field in the response request, which judges messages separately. The field is a list, and each entry has three parts:

* `item_id`, which identifies the message
* `determination`, your finding for that message
* `policy_category`, a category or `null`

For an entry whose determination is `no_violation`, `policy_category` is always `null`. Note the singular name: the case-level field is `policy_categories`. You still have to send the top-level `determination` for the whole Safety Case, along with `policy_categories` if that determination is `violation`.